# Decision guide: video, interaction and messages in Zoom Client View

The Zoom Meeting SDK Web Client View embeds a full-page Zoom meeting through the `ZoomMtg` object. The questions below map to settings listed in the Zoom plugin's `zoom-meeting-sdk-web-client-view` skill.

**Is 720p enough?** The `ZoomMtg.init()` option `enableHD` turns on 720p video and has a default of `true` from version 2.8.0 onward. For 1080p, set `enableFullHD` to `true`. That option applies to webinar attendees and defaults to `false`.

**Do any standard features need removing?** Chat (`isSupportChat`), webinar Q&A (`isSupportQA`), polling (`isSupportPolling`), closed captions (`isSupportCC`), breakout rooms (`isSupportBreakout`), nonverbal feedback (`isSupportNonverbal`) and audio/video (`isSupportAV`) are all enabled by default. Pass `false` only for those you want off.

**Is Simulive needed?** It is off until `isSupportSimulive` is set to `true`. Two other toggles share the `false` default but work in reverse: `disableVoIP` disables VoIP and `disableReport` disables the report feature.

```javascript
ZoomMtg.init({
  leaveUrl: '/meeting-ended',
  enableFullHD: true,
  isSupportBreakout: false,
  success: () => console.log('SDK initialized'),
  error: (err) => console.error('Init failed:', err)
});
```

The example includes `leaveUrl`, the required URL to redirect to after leaving.

**Should the application react to messages?** Three communication events are available through `ZoomMtg.inMeetingServiceListener`. Choose `onReceiveChatMsg` for chat messages, `onReceiveTranscriptionMsg` for transcription and `onReceiveTranslateMsg` for translation.

```javascript
ZoomMtg.inMeetingServiceListener('onReceiveChatMsg', (data) => {
  console.log('Chat message:', data);
});
```